**Reference: Tools Listed for Meridian Connector for Xero**

Meridian Connector for Xero is a Claude plugin marketplace listing for handing client accounting work to Meridian Starter. The listing names 24 tools in alphabetical order. They are sorted here into three groups by the kind of record in each name.

| Group | Record | Tools |
|---|---|---|
| Invoices, credit notes and payments | Invoices | `create-invoice`, `approve-invoice`, `download-invoice-pdf` |
| | Credit notes | `create-credit-note`, `approve-credit-note`, `allocate-credit-note` |
| | Payments | `create-payment` |
| Ledger and assets | Accounts | `create-account` |
| | Bank transactions | `create-bank-transaction` |
| | Manual journals | `create-manual-journal`, `delete-manual-journal` |
| | Fixed assets | `create-fixed-asset`, `create-fixed-asset-type` |
| | Tracking | `create-tracking-category`, `create-tracking-options` |
| Contacts, items, quotes, purchasing and attachments | Contacts | `create-contact`, `create-contact-group`, `add-contact-group-contacts` |
| | Items | `create-item` |
| | Quotes | `create-quote` |
| | Purchase orders | `create-purchase-order`, `download-purchase-order-pdf` |
| | Attachments | `create-attachment-upload`, `download-attachment` |

Comparing the groups shows how the verbs are distributed. Most names begin with `create`, and that verb appears in all three groups. The `approve` verb occurs twice, once for invoices and once for credit notes, and `allocate` occurs only for credit notes. Among these 24 names, the single `delete` tool is `delete-manual-journal`, in the ledger group, and the single `add` tool is `add-contact-group-contacts`. Three names begin with `download`: one for invoice PDFs, one for purchase order PDFs and one for attachments. The first group has seven tools, the second has eight and the third has nine.